**Change, keep and reset in the same Claude Tag request**

*Q: Terse version: what happens to each field here, and to the ones I didn't list?*

```python
client.beta.organization.claude_tag.slack_channels.update(
    "slch_011CZkZmRt4vNq8sHbYw2KdX",
    settings={"enabled": False, "instructions": None},
)
```

With the Claude Tag API (beta, for Claude Enterprise organizations), this Python call has three outcomes. `enabled` is sent with a value, so it changes and Claude turns off in the Slack channel. `instructions` is sent as `null` (`None` in Python), so the channel's stored instructions are cleared and only inherited ones apply. Anything left out, such as the guest policy, keeps its current value. The update is all or nothing: if the API rejects one setting for a channel or workspace, it stores none of them.